`zoomSdk.startCollaborate()` is the Zoom Apps SDK call with which the host starts Collaborate mode, where all meeting participants share app state in real time. In the Zoom plugin's example the host passes `shareScreen: true`, which also shares the app screen. The app then registers a handler for the `onCollaborateChange` event to hear about changes in collaborate state.

```javascript
await zoomSdk.startCollaborate({
  shareScreen: true  // Also share the app screen
});

zoomSdk.addEventListener('onCollaborateChange', (event) => {
  console.log('Collaborate state changed:', event);
});
```